**Q: In my Agent Skill, `SKILL.md` links to `guide.md`, which links to `details.md`, which links to `edge_cases.md`. Nicely modular, right?**

Splitting is right, but the chain isn't. Putting additional details in separate files when needed is good practice, yet file references in an effective Skill go only one level deep. Flatten the structure so that `SKILL.md` points directly to each of the three files.

This still gives you progressive disclosure, where Claude reads additional files only as a task requires them and unread files cost no context tokens. Use it appropriately: separate files are for cases where the extra detail calls for them, such as a `SKILL.md` body that would otherwise not stay under 500 lines.